The head of an IT operations group has a backlog of small internal tools that people keep requesting and nobody has time to build. He asks a colleague how fast an AI agent could realistically fill a gap like that, and whether it would turn up anything useful.

His colleague points to Anthropic's case study of etoro, a trading and investing platform that runs more than 20 of its own agents built on Claude Code. According to that account, an etoro team asked for a capability that did not exist yet, and an etoro agent shipped it the same day. The first automated monitoring sweep then flagged 25 hidden issues, and it caught them before a single user had noticed them. Both results, same-day delivery and 25 issues found early, are as reported in the etoro case study.